Long chess lessons expose a weak spot in a coaching app. Claude reasons before commenting on each move, and the developer wrote a filter that walks the conversation history and strips out older reasoning by hand. The filter is one more piece of code to maintain.

Context editing on Claude Platform provides strategies that manage conversation context automatically, and one of them targets this content. On October 28, 2025, context editing was expanded with thinking block clearing, identified as `clear_thinking_20251015`, which enabled automatic management of thinking blocks, the blocks that hold Claude's reasoning. The developer can use the `clear_thinking_20251015` strategy in place of the custom filter. Context editing itself had launched in beta on September 29, 2025, when it supported clearing older tool results and calls, so thinking block clearing was the later addition.